**Q: Say a note documents a service and the lookup finds no code for it. Will Claude put down its best guess so the line isn't blank?**

The procedure-coding skill in the anthropics/healthcare repository tells Claude to leave it off. Two conditions have to hold together: the service that Claude abstracted from the note has no matching code in the lookup results, and Claude cannot confidently propose one. In that case the skill's instruction is to "omit it rather than guessing." The final output is a list of the CPT and HCPCS Level II codes that belong on the claim, so a service that was documented but could not be coded with confidence has no line in that list.